**Detecting that a fallback model finished an answer**

A Claude model can decline partway through a reply. If fallbacks are set in `ClaudeForFoundationModels`, the beta Swift package for Apple's Foundation Models framework (OS 27 betas), the fallback model picks up from the text already written, so the reader sees a single answer. The switch is marked by an empty text segment. To learn which model declined (`fromModelID`) and which one took over (`toModelID`), go through the session's response entries and read `claudeHandovers`:

```swift
for case .response(let entry) in session.transcript {
  if let handover = entry.claudeHandovers.last {
    print("\(handover.fromModelID) declined, and \(handover.toModelID) finished the answer")
  }
}
```